**`name` and `arguments` in an MCP `tools/call` request**

`name` and `arguments` tell a Model Context Protocol (MCP) server what to execute and with which inputs. In protocol version 2026-07-28, `name` must match exactly the tool name from the `tools/list` discovery response, such as `weather_current`, and a simplified name will not do. The exact match lets the server identify the right tool. `arguments` contains the input parameters as the tool's `inputSchema` defines them. Below, `location` is required, and `units` is optional with the default `metric`.

```json
"name": "weather_current",
"arguments": {
  "location": "San Francisco",
  "units": "imperial"
}
```